# Decision guide: reading authentication outcomes in the Zoom Windows Meeting SDK

This guide draws on the Windows authentication example in the Zoom plugin for Claude, part of Anthropic's knowledge-work-plugins repository. It covers the period after an app calls `SDKAuth` with its JWT (JSON Web Token).

**`SDKAuth` returned `SDKERR_SUCCESS`. Is the app authenticated?** Not yet. That value only means the call was made. The real result comes later through the `onAuthenticationReturn` callback, and the app has to wait for it.

**No callback has arrived.** Check that the waiting code processes Windows messages, a step the plugin's guide marks as critical for SDK callbacks:

```cpp
MSG msg;
while (PeekMessage(&msg, NULL, 0, 0, PM_REMOVE)) {
    TranslateMessage(&msg);
    DispatchMessage(&msg);
}
```

**The app's own wait ran out.** The example's `WaitForAuthentication` function runs that message pump repeatedly until the authenticated flag is set. It gives up after a default of 30 seconds and sleeps 100 milliseconds on each pass to avoid CPU spinning.

**The callback arrived.** Read its `AuthResult` argument. The example handles five named values:

- `AUTHRET_SUCCESS`: the app is authenticated and the flag is set.
- `AUTHRET_KEYORSECRETEMPTY`: the SDK key or secret is empty.
- `AUTHRET_JWTTOKENWRONG`: the JWT token is invalid.
- `AUTHRET_OVERTIME`: authentication timed out.
- `AUTHRET_NETWORKISSUE`: there is a network connection issue.

Two timeouts are involved and should be kept apart. `AUTHRET_OVERTIME` is a value delivered through the callback, while the 30-second limit belongs to the example's own waiting function.